`--ignore-scripts` and its equivalents are used in both install steps of the Anthropic TypeScript SDK ecosystem test runner: the frozen install from a project's lockfile and the addition of the packed SDK tarball. Neither step runs dependency lifecycle scripts, so a test project cannot rely on a `postinstall`. Prebuilt binaries that ship as `optionalDependencies` still work, and esbuild, workerd and rolldown are examples of these.